A locksmith once paid for a website report that ran to dozens of items, and he never acted on it. He wants something he can read in a few minutes.

The audit checklist in the seo-ai-visibility skill, part of Anthropic's Small Business plugin, tells Claude to put five findings in the body of the report and everything else in an appendix. Its sample report, for a made-up business called Okonkwo Mechanical, opens with a one-line summary, then gives ordered fixes with impact and time estimates, and ends with what could not be checked:

```
Fix these five, in order:

1. robots.txt blocks GPTBot and ClaudeBot        High impact · 10 minutes
2. No schema.org markup on any page              High impact · 1 hour
3. Service area says "tri-state" — no towns      High impact · 30 minutes
4. Google Business Profile hours are wrong       High impact · 15 minutes
5. No llms.txt                                   Medium impact · 20 minutes

Nine more findings in the appendix, none urgent.

What I could not check: the customer portal at /account is behind a login.
```